Substantially more tool calls in agentic search and coding appear when Claude Opus 4.8 runs at `high` or `xhigh`. These are levels of the effort parameter, which tunes intelligence against tokens spent, and turning it up increases tool usage, with knowledge work benefiting especially. The model's underlying tendency is to favor reasoning over calling a tool, which produces better results in most cases.